Assuming that requests always come before their answers, a pet-boarding app reserves a kennel whenever the agent asks. Occasionally it acts on a request that had already been settled earlier in the feed.

In a Claude Managed Agents (beta) stream, the server's result for a custom tool call (a tool the application runs) can arrive before the call itself. A C# client handles this by keeping a `HashSet<string>` of call IDs that already have a `BetaManagedAgentsUserCustomToolResultEvent`. Calls in that set are skipped. The ID is also removed from `approved`, the dictionary of allowed calls waiting to run, so a settled call isn't executed later.

```csharp
Dictionary<string, BetaManagedAgentsAgentCustomToolUseEvent> approved = [];
HashSet<string> closed = [];

// in the event switch:
case BetaManagedAgentsAgentCustomToolUseEvent call when !closed.Contains(call.ID):
    // check the permission, then run or ask
    break;
case BetaManagedAgentsUserCustomToolResultEvent result:
    approved.Remove(result.CustomToolUseID);
    closed.Add(result.CustomToolUseID);
    break;
```